When a user of Claude Desktop on third-party (3P) runs Import from claude.ai and fetches an export in the import wizard, the claude.ai sign-in and approval pages load their scripts from `assets-proxy.anthropic.com`. The download of the export itself comes from a different host, `storage.googleapis.com`. Both belong on the perimeter firewall allowlist when import is enabled, although the app's **Egress** list can leave them out.